**Makebox Crm connector**

Makebox Crm is the connector included in AI CRM by MakeBox, a plugin in the Claude marketplace. According to the plugin's listing, it connects to `mcp.makebox.ai`. The connector's name is written "Makebox Crm", with different capitalization from the plugin's own name. The plugin as a whole is for working with an authorized CRM (customer relationship management) location through MakeBox MCP.